**Q: Just installed Anthropic's `ant` CLI. How do I log in, and what will it ask me? I'm a member of two organizations, if that matters.**

Run this in your terminal:

```bash
ant auth login
```

The command opens your browser for the sign-in. Belonging to two organizations does matter: the first time you sign in, you select which organization to use, a choice that applies to anyone who belongs to more than one. After the organization, you pick a workspace. Someone with a single organization would select just the workspace. Signing in with the CLI this way is the recommended method for local development against the Claude API.